Client setup for self-hosted Claude Managed Agents depends on how the server was started. On Kubernetes, you set the address and key variables and leave the port-forward running. With the quickstart stack, the server answers on port 8400 of 127.0.0.1, and the key is pulled out of the `.env` file, so the commands must run in the directory that holds that file:

```bash
export ANTHROPIC_BASE_URL=http://127.0.0.1:8400
export ANTHROPIC_API_KEY=$(grep '^CMA_SERVER__API_KEY=' .env | cut -d= -f2)
```

In both deployments, the variables that the SDK and the `ant` CLI use are `ANTHROPIC_BASE_URL` and `ANTHROPIC_API_KEY`.